Anthropic encourages its users not to use its products and services to process personal data. It gives this guidance to people on consumer products such as Claude Free, Pro and Max, including accounts on those plans that use Claude Code. The encouragement is one of the steps Anthropic lists for minimizing the privacy impact of training on individuals, alongside due diligence on licensed data and its rules against accessing password-protected pages or bypassing CAPTCHA controls.